**Restricting Claude API usage data to the standard tier**

To count only the tokens served on the standard service tier, filter Anthropic's messages usage report when requesting it. The report comes from the Admin API endpoint `usage_report/messages`, which takes an Admin API key (`sk-ant-admin...`), and the tier filter is the array parameter `service_tiers[]`. This Python snippet builds the parameters for seven days of standard-tier usage in daily buckets:

```python
from datetime import datetime, time, timedelta

end_time = datetime.combine(datetime.utcnow(), time.min)
start_time = end_time - timedelta(days=7)
params = {
    "starting_at": start_time.strftime("%Y-%m-%dT%H:%M:%SZ"),
    "ending_at": end_time.strftime("%Y-%m-%dT%H:%M:%SZ"),
    "service_tiers[]": ["standard"],
    "bucket_width": "1d",
}
```